**I thought Claude Code took care of a plugin's npm packages. Mine has a `package.json` and a lockfile, it's listed by relative path in a marketplace I added from a folder on disk, and there's still no `node_modules`. Bug?**

That is expected. The automatic dependency install targets the version directories Claude Code copies into its plugin cache. A relative-path plugin from a marketplace you added from a local path loads in place, and Claude Code doesn't install Node.js dependencies into that source directory.

You have two ways to supply them. One is to install the packages in the source directory yourself. The other is to install them from a hook into `${CLAUDE_PLUGIN_DATA}`, the plugin's persistent data directory, which is kept across updates.